Marta builds internal dashboards, and her next screen shows the details of one role in her company's Claude Enterprise organization. She has to lay out the card before wiring it up, so she wants to know what comes back from a lookup that works.

The Get RBAC Role endpoint of the Claude API (`GET /v1/organizations/rbac_roles/{rbac_role_id}`, Claude Enterprise organizations only) answers a successful request with HTTP 200 and an `RBACRole` object. The example response carries six fields: `id`, `created_at`, `display_name`, `source`, `type` and `updated_at`.

```json
{
  "id": "rbac_role_016J8xVtKpDq3Wy9ZmN2hR4s",
  "created_at": "2024-10-30T23:58:27.427722Z",
  "display_name": "Project Editor",
  "source": {
    "type": "built_in"
  },
  "type": "rbac_role",
  "updated_at": "2024-10-30T23:58:27.427722Z"
}
```

Marta can sketch her card around these example fields.